Where a company manages connectors, an admin can add the plugin for all of its people. Getting started costs nothing, and the step involved is creating a Prophecy account during the connection process. These are the ways Prophecy gives for beginning with Prophecy DataGPT, its governed data plugin in the Claude marketplace.